`agentpolicy collect-audit` is the audit collector of the openshell-policy reference in `anthropics/claude-quickstarts`, which runs Claude Managed Agents tools in NVIDIA OpenShell sandboxes. Running on the sandbox host, it follows every worker sandbox's stream. From that stream it keeps the allowed network decisions that the sandbox's policy explains, and these count as evidence of use. Denied decisions are kept too, but apart from the allowed ones, as a record.